The Apollo connector is an optional addition for account research in Claude Cowork. It pulls firmographics (descriptive data about a company), contacts and recent signals, so the one-page account brief opens with who is in the room. Because the connector is optional, a seller can produce the brief without it, working from other connected tools such as Salesforce and Google Drive.